`403 Forbidden` is all a hotel group's developer gets when he tries to copy cloud conversations with Claude into a data warehouse. His script reuses an `sk-ant-admin01-...` key.

That is an Admin API key, which the Compliance API's remote session endpoints refuse. They need a Compliance Access Key with the `read:compliance_user_data` scope, sent as `x-api-key`, and a Claude Enterprise organization; coverage of some products is in beta.

The export has two steps. `GET /v1/compliance/apps/sessions/remote` lists session metadata, and the messages endpoint returns one session's transcript of prompts, responses, and tool calls and results:

```bash
curl --fail-with-body -sS \
  "https://api.anthropic.com/v1/compliance/apps/sessions/remote/cse_01WpQrStUvXyZaBcDeFgHjK6/messages" \
  -H "x-api-key: $ANTHROPIC_COMPLIANCE_ACCESS_KEY" \
  -H "anthropic-version: 2026-10-21"
```

Both endpoints are read-only. They support eDiscovery (electronic discovery) exports and data loss prevention (DLP) enforcement.